Fetching user preferences, a session's transcript, or a project's contents through Claude's Compliance API does not call for a separate permission for each. One scope handles them together with chats, messages, files, session metadata, the organization's users, and the members of groups. Its name is `read:compliance_user_data`, and it is chosen while creating a Compliance Access Key, the key type available to organizations in a Claude Enterprise tenant.